The `custom_connection` form, which Claude shows when a customer adds a connector and enters their own OAuth client, links to help pages that the developer supplies. One page tells customers where to find their server URL, and another tells them how to get the credentials. The credentials page has required content: it must explain how to create an OAuth client for Claude in the developer's product and how to register the redirect URI `https://claude.ai/api/mcp/auth_callback`.